A regional sales director at a medical supplies distributor is frustrated. His company gave everyone AI tools, yet many reps ignore them. His star closer has a set of clever prompts that nobody else has seen. When the finance team asks what it all costs, he has no answer. He wonders whether his team is unusual.

By Anthropic's account, it is not. In its September 15, 2026 article "Building an AI-native revenue organization," Anthropic says it hears the same challenges in its conversations with revenue leaders. Half the team barely touches the AI it already has. The best sellers build skills and prompts that no one else uses. Leadership has no visibility into usage and spend. The director's three complaints match that list, and Anthropic wrote a guide of the same name on rolling out Claude across sales to help such teams.